**What fills the gap between two turn spans?**

A single user message to a Claude Managed Agents session can yield two turn spans with an interval between them. That pattern appears when the model requests a custom tool: the first turn stops with `requires_action`, and the next begins only after the tool result arrives through `sessions.events.send`. During the interval, the SDK's session tool runner executes the tool in your application. With SDK tracing set up, OpenTelemetry shows that run as a span such as `anthropic.custom_tool_use list_issues`, possibly holding spans that your code created.